Prompt engineering, as Anthropic's article "Best practices for prompt engineering for 2026" defines it, is the craft of structuring instructions to get better outputs from AI models. It covers four activities: phrasing queries, specifying style, providing context and guiding the model's behavior toward one's goals. The article contrasts two outcomes. A poorly structured prompt might take several back-and-forth exchanges before the intent is clear, while a well-engineered one reaches the result in one shot.